**Support thread: reading the result of a server chart downgrade**

**Operator:** I'm redeploying the old release of self-hosted Claude Managed Agents on Kubernetes. My `$server` variable prints nothing.

```bash
server=$(kubectl -n cma-server get deployment -l anthropic.com/role=server -o jsonpath='{.items[*].metadata.name}')
echo "$server"
```

**Colleague:** That query selects by the `anthropic.com/role` label, which has values such as `server`, `dispatcher` and `sandbox`. With empty output, check that `kubectl` points to the right cluster.

**Operator:** It pointed at staging, and I've fixed that. The dispatchers, sandboxes and servers are stopped. I ran this from the old archive's top directory, it failed, and now no migration log exists.

```bash
helm upgrade cma-server kubernetes/server/chart --namespace cma-server -f cma-server-values.yaml --wait
```

**Colleague:** A failed migration's log disappears. Repeat the `helm upgrade` in a second terminal, and read the log in the first one while Helm waits:

```bash
kubectl -n cma-server logs job/$server-migrate
```

**Operator:** The number after `binary:` is the new release's.

**Colleague:** That's the wrong log. Run the log command again until it shows the old release's number.

**Operator:** Now it shows the old number, along with `cannot downgrade`. Should I deploy the sandbox chart anyway?

**Colleague:** No. The sandbox chart at `kubernetes/chart` goes out only after Helm succeeds on the server chart, once per environment with that environment's release name, namespace and values file. With `cannot downgrade` in the log, wait for Helm to fail, skip the remaining redeploy steps, and restore your database backup.

**Operator:** Our other cluster uses autoscaling. Is anything different there?

**Colleague:** The usual server `helm upgrade` doesn't start stopped servers under autoscaling. Autoscaled servers have their own two steps for that.